An audit script that reports where Claude is active in Slack would be wrong to count a missing on/off value as "off". A channel without its own value takes the state from a higher level, so Claude may be on or off there. The script has to read what applies in the channel to find out. In the Claude Tag API, a Claude Enterprise-only beta, this case appears as an `enabled` setting of `null`.